`builder()` on `MessageCreateParams` offers one method per request parameter in the Anthropic Rust SDK (beta), so a Claude API request is written as a chain of calls:

```rust
let params = MessageCreateParams::builder()
    .model(Model::ClaudeOpus5_6)
    .max_tokens(1024)
    .messages([MessageParam::user("Hello, Claude")])
    .build();
```

Required parameters are checked by the compiler. Code that omits one of them does not compile.